**I was going through the reference for `anthropic_beta_claude_tag_slack_channels` and wanted to pull an ID out of every settings level for a report. What can I read from `default` and `slack_default`?**

The schema lists no nested attributes for either one. In this data source of the Anthropic Terraform provider, which is in public beta, `default` and `slack_default` are read-only members of `items.sources.guest_policy` and of each entry in `items.sources.instructions`, but neither has an identifier documented beneath it. The channel and workspace members are the ones that carry identifiers. For example, under `items.sources.guest_policy`, `slack_channel` and `slack_parent_channel` each hold a `slack_channel_id` starting with `slch_`, `slack_workspace` holds a `slack_workspace_id` starting with `slws_`, and `slack_grid_channel` holds a `slack` object with `channel_id` and `workspace_id`.